A developer is building an inventory assistant for a bicycle shop. The app calls the Claude API, and Claude also calls back into the shop's stock server. The network administrator asks for "the Anthropic addresses" and gets confused when two lists come back.

Anthropic services use fixed IP addresses in two directions, and both are named from Anthropic's point of view. Outbound addresses are the ones Anthropic connects from when it reaches your systems, such as an MCP server that receives tool calls. Inbound addresses are the ones your network connects to when it reaches the Claude API, Claude Console, and claude.ai, including Team and Enterprise plans.

So the shop app's requests to the Claude API go to inbound addresses, while calls to the stock server arrive from outbound addresses. The fixed addresses don't change without notice, although some traffic uses other addresses.